To tell the Claude API which member should get a new organization role, a request to the Update User endpoint puts that member's User ID in the URL path. The JSON body carries the new role, while the path picks out the person. The ID is a string placed after `/v1/organizations/users/`, and the path parameter that holds it is named `user_id`, giving the full form `POST /v1/organizations/users/{user_id}`.